A startup founder is setting up a new project from scratch and wants to know which things an assistant could add to the team's tracker for her, before she types everything in by hand. Her workspace is in Shortcut.

The Shortcut plugin for Claude names its tools, the individual actions Claude can call, in its marketplace listing. Nine of them create something. For the main planning items there are `create_story`, `create_epic`, `create_iteration` and `create_doc`. Comments have two tools, `create_story_comment` and `create_epic_comment`. The remaining three are `create_label`, `create_story_checklist_item` and `create_story_link`. With these in the list, she can describe in natural language the epics, stories, iteration and doc she wants and ask Claude to create them, within what her own Shortcut account permits.